Guidance for a Claude Managed Agents agent can be supplied in two places at creation, each with its own ceiling. Text that defines the agent's behavior belongs in the system prompt, which may be as long as 100K characters. Customized best-practices context, delivered with progressive disclosure, comes as skills, and one agent can list no more than 500 of them. Neither is required. In `agents.create()`, the first is the `system` string and the second is the `skills` array.